**Packaging Patterns in the Anthropic SDKs for Google's Agent Platform**

Eight languages of the Anthropic client SDK can call Claude Models on Google Cloud (Google managed), the Claude offering on Google Cloud's Agent Platform. Their install steps fall into four patterns, which makes them easier to remember.

**An option on the main package.** Python enables the `vertex` extra with `pip install -U "anthropic[vertex]"` and uses `AnthropicVertex`. Rust enables a `vertex` feature, adds `tokio`, and uses `vertex::Client`:

```bash
cargo add anthropic --features vertex
cargo add tokio --features macros,rt-multi-thread
```

**One dedicated package.** TypeScript installs `AnthropicVertex` with `npm install @anthropic-ai/vertex-sdk`. C# runs `dotnet add package Anthropic.Vertex` and works with `AnthropicVertexClient`.

**A core SDK plus a Vertex companion.** Java declares `com.anthropic:anthropic-java:3.27.0` and `com.anthropic:anthropic-java-vertex:3.27.0` in Gradle or Maven, then uses `VertexBackend`. Go fetches two paths and connects through `vertex.WithGoogleAuth()`:

```bash
go get github.com/anthropics/anthropic-sdk-go/v2
go get github.com/anthropics/anthropic-sdk-go/v2/vertex
```

**The SDK plus a Google auth package.** PHP names both packages in one command, `composer require anthropic-ai/sdk google/auth`, and its client is `Anthropic\Vertex\Client`. Ruby uses two commands, `bundle add anthropic` and `bundle add googleauth`, and its client is `Anthropic::VertexClient`.

Several names look alike. `AnthropicVertex` belongs to Python and TypeScript, `AnthropicVertexClient` to C#, and `Anthropic::VertexClient` to Ruby. Go is the case where the entry point is a function call, `vertex.WithGoogleAuth()`.